# Pre-launch checklist: reporting connector use from local session transcripts

Run through this list before shipping a job that reports connector (MCP server) calls from the Compliance API's local session messages endpoint. The endpoint requires a Claude Enterprise organization and a Compliance Access Key with `read:compliance_user_data`; coverage of some products is in beta.

- [ ] **Cowork and Claude Code are matched by name.** Each connector tool call is a `tool_use` block whose `name` follows `mcp__<server>__<tool>`. MCP traffic, like most server tool traffic, is normalized into ordinary `tool_use` and `tool_result` blocks.
- [ ] **Claude Science is matched by code.** It reaches connectors from code run through its `repl` tool, so no block bears a connector's name. Parse `input` and look for calls such as `host.mcp("<server>", "<tool>", ...)`.
- [ ] **Claude Science requests send `tool_use_input_max_bytes=-1`.** At the 10,000-byte default, long code can be cut before the connector call appears.
- [ ] **The report doesn't assume connector output is present.** A Claude Science `tool_result` holds it only where the code printed it.
- [ ] **Cap values are legal.** `tool_use_input_max_bytes` and `tool_result_max_bytes` both default to 10,000 bytes. `-1` means the server maximum, about 1 MiB per string; anything above the maximum is clamped; `0` returns 400 Bad Request.
- [ ] **The JSON parser sees only untruncated inputs.** `input` is a string of encoded JSON, and it stops being valid once cut. Check `truncated`, then refetch with a higher cap if needed.
- [ ] **The "page too large to read" 400 is never retried.** On a very large session, a request that used `order=desc` must give way to an oldest-first read with no `order` and no `page`, and a client timeout of 5 minutes or more.